A developer building a network self-service form for a film post-production studio wants helpful messages instead of "Error 400" when a colleague submits a bad set of permitted addresses for Claude.

The Admin API's IP allowlist endpoints (beta, header `admin-ip-allowlist-2026-10-22`) put a specific code in `error.details.error_code`, with related fields beside it in `error.details`. Three codes appear only while the allowlist is on:

* **400 `ip_allowlist_would_lock_out`:** The new list omits the address sending the request. The form can show `current_ip` and ask for a range that covers it.
* **400 `ip_allowlist_cannot_remove_last_range`:** The new list is empty. Keep a range, or turn the allowlist off in settings first.
* **403 `ip_not_in_allowed_range`:** The request came from an unlisted address. Send it from a listed one, or try later if the range was just added.

The lockout check protects only the sender's address, not other users or systems.